Viktor, a cloud administrator at a podcast network, has been asked to let Zoom write call recordings into a company storage bucket, and he wants to know how Zoom would be granted access. The feature involved is BYOS (Bring Your Own Storage) in the Zoom Video SDK, where Zoom saves cloud recordings directly to a customer's Amazon S3 bucket.

The Video SDK skill in the partner-built Zoom plugin (anthropics/knowledge-work-plugins) gives two authentication options. The first is an AWS Access Key, which the skill describes as the simpler setup. The second is Cross Account Access, which works through IAM role assumption and which the skill calls more secure. Viktor's choice is therefore between easier configuration with the access key and stronger security with the assumed role.